A small team building a recipe app runs nightly checks on GitHub Actions that ask Claude to review new recipe text. They want those jobs to reach the Claude API with credentials that live only briefly, rather than a fixed secret pasted into the repository settings.

Workload Identity Federation (WIF) on Claude Platform fits this need. It works in three steps. First, the workflow run asks GitHub's hosted issuer, `https://token.actions.githubusercontent.com`, for a signed identity token, which any GitHub Actions run can request. Second, the workflow trades that GitHub token for an Anthropic access token that is short-lived. Third, the CI jobs present the Anthropic access token when they call the Claude API.

A federation rule in the team's Anthropic organization decides which runs may make the exchange, by matching claims in GitHub's token.